The noise bar is the measured amount by which an eval's score varies between runs of the same configuration. In a Claude cost walk, which probes model × effort cells (one model at one effort setting) for a cheaper setup, it is measured before the first probe. Two methods work: repeat runs of the incumbent configuration, or pass@k over existing results files. The resulting number is what the quality-floor margin and the promotion rule use.